A recipe app lets cooks import dishes from cooking blogs. Its agent tries to open a blog page, and the attempt comes back with `url_not_in_prior_context`.

That error comes from `web_fetch`, the tool that retrieves web pages in self-hosted Claude Managed Agents. The tool fetches only URLs that come from certain sources, and this address didn't qualify. The fix is on the client side: the recipe app should send the blog's URL to the session in a user message, so that the tool can accept it.

Suppose the fetch fails again after that change. The developer should then check whether the page redirects to another site, for example because the blog moved to a new host. If it does, the app should send the final URL, where the redirect lands, in place of the original one.